**Q: I assume the launch-your-agent skill wires up Linear and my Stripe API key the same way, since both need credentials. Is that right?**

No. Both use a Vault credential in Claude Managed Agents, but the skill's interview guide treats them as different input types. A SaaS product behind a login that has a remote MCP server, such as Slack, Linear, Notion or GitHub, needs three pieces: an `mcp_servers` entry, an `mcp_toolset`, and a Vault credential of type `mcp_oauth` or `static_bearer`. An API or CLI that authenticates with an API key, such as Stripe, Airtable or your own backend, maps to a Vault `environment_variable` credential, with host allowlisting set on that credential. Linear takes the first route, and your Stripe key takes the second.